**I'm reviewing a pull request that sets up programmatic tool calling on the Claude API. The author left a TODO saying "find the beta header." What should I tell them?**

Tell them to delete the TODO, because no beta header was required for the tool version involved. As of June 18, 2026, the thing to check was the version of the code execution tool: `code_execution_20260120` was the minimum version for programmatic tool calling. A developer adopted it by setting the tool's `type` field to that value:

```
"type": "code_execution_20260120"
```

The same version also added REPL state persistence to the code execution tool. It was available on Claude Fable 5, Claude Mythos 5, Claude Opus 4.5 and newer, and Claude Sonnet 4.5 and newer, so confirm the pull request targets one of those models.